**Worked Example: Two Small Businesses and One Redesign Plugin**

Suppose two people find Website Redesign & Landing Page Design in the Claude marketplace on claude.com. It is a plugin for redesigning websites and designing landing pages from a link. Under "What's included" they see two entries: website-redesign, and Pagespool for Website Screenshots, which connects to api.pagespool.com.

*The shop owner.* The first person sells candles through a Shopify shop and wants a new design. She gives Claude the link to her shop. According to the plugin's listing, Claude views the linked page in a real browser and then builds a new version with her own photos, prices and colors. She receives a finished HTML page. Because her shop runs on Shopify, the listing says that she gets a section file too, so she ends up with two deliverables.

*The newcomer.* The second person has just started a bicycle repair business and has no website, so he has no page of his own to link. The listing provides for this case: someone with no site yet can link a page they like. He picks a page whose design appeals to him and gives Claude that address instead.

Both requests begin with a link. The shop owner links her own page, while the newcomer links someone else's, and the section file is the addition that the listing names for a Shopify shop.